A plant nursery runs two Messages API services. Its care-advice chat uses Claude Opus 5.5 and sometimes rewrites an old customer message to fix typos. Its order assistant uses Claude Sonnet 5.6 and names another Sonnet model as a backup. The developer expects to redo the reasoning and tool settings for Claude Opus 5.6.

That work isn't needed. From either Claude Opus 5.5 or Claude Sonnet 5.6, the settings for thinking and tool choice carry over. Both services do need a check against the data retention requirement of Claude Opus 5.6.

Each service then has one item of its own. For the chat on Opus 5.5, the developer checks whether the code edits earlier turns, since those must stay unchanged when thinking blocks are sent back. For the assistant on Sonnet 5.6, any Sonnet model named as an advisor or a fallback has to be replaced.